**Claude Tag and new channel messages**

Claude Tag begins a fresh conversation whenever it receives a new message in the channel instead of a reply within an existing thread. Such a message should therefore carry the details that Claude Tag needs to do the work. For a request about a data warehouse number, those details include the metric and the time period.